**I'm writing an inline plugin list in Claude Code settings. Which fields does each plugin accept, and can `source` be a relative path like in a repo marketplace?**

In a `settings` marketplace source, the type that keeps its catalog inline in `extraKnownMarketplaces`, each item in `plugins` takes eight fields: `name`, `source`, `description`, `version`, `strict`, `engines`, `headers`, and `headersHelper`.

A relative path won't work for `source`. An inline catalog has no hosted file and no repository behind it, so a relative path has nothing to resolve against. Write each item's `source` as an object type instead. A `github` plugin source is one example, with the fields `repo`, `ref`, and `sha`.